**Opus Plan Mode in Claude Code**

Opus Plan Mode was introduced in Claude Code 1.0.77 on August 14, 2025, as a new setting in the `/model` command. With it selected, Claude Code ran Opus only while in plan mode and ran Sonnet otherwise. One setting thus split the work between two Claude models according to whether plan mode was active.